**When Claude Code edits files through a shell command, can the result show what changed?**

It can, starting with version 2.1.269. That release added a diff of the files a Bash command changed to the Bash tool result. The Bash tool is the tool through which Claude Code runs Bash commands, and the tool result is what comes back after a command runs. The feature has a condition: the diff is included when the Bash tool handles file edits. The setting tied to this behavior is named `bashEditDiffEnabled`, so that is the name to look for when configuring whether Bash results carry the diff.